Fatima leads a team that maintains payroll software. Requirements live in Jira tickets and architecture notes live in Confluence, so her developers begin every task by copying text from both into Claude Code. She is looking for a way to let Claude reach those two systems itself.

One server covers both: `mcp-atlassian` allows Claude to access Confluence and Jira. It is an MCP server, a program that links Claude Code to outside services over the Model Context Protocol. Claude Code has an MCP client built in, so a developer only has to register the server:

```bash
claude mcp add [server-name] [command-to-start-server]
```

The brackets stand for the server's name and the command that launches it. Once registered, the server is connected automatically when Claude Code starts, and Claude can read ticket requirements from Jira and access Confluence.